**I parsed `uncached_input_tokens` from Claude's usage report as our total input. It seems low. What did I miss?**

That field is one of four input quantities in each row of `GET /v1/organizations/analytics/usage` (Usage and Cost Analytics API). A row carries:

```
uncached_input_tokens
cache_read_input_tokens
cache_creation.ephemeral_5m_input_tokens
cache_creation.ephemeral_1h_input_tokens
output_tokens
```

The first is uncached input, and the second is input read from the prompt cache. Cache writes appear as two separate counts under `cache_creation`, one for each of the `5m` and `1h` variants. The last field holds the tokens the model generated. If your application uses prompt caching, part of its input sits in the three cache fields, so read all four.